**Step one of the conditional workflow pattern**

The conditional workflow pattern is a way of writing an Agent Skill on Claude Platform (instructions that Claude reads from a `SKILL.md` file when they become relevant) so that it covers a decision point. Its first step asks Claude to determine the kind of task. Short routing lines then pair each question with the name of the procedure to follow, and the procedures appear further down.

```markdown
1. Determine the modification type:

   **Creating new content?** → Follow "Creation workflow" below
   **Editing existing content?** → Follow "Editing workflow" below
```